Span nesting is how Claude API spans join your own OpenTelemetry traces in PHP. Three levels are involved. Your application's span is the outermost, the SDK span from the Anthropic PHP SDK sits inside it, and the API span sits inside the SDK span. You get this structure by calling the SDK from inside one of your own spans.